**Why auto memory outlasts old transcripts in Claude Code**

A note that Claude saved to auto memory can still be there after the transcript of the session that produced it is gone. `MEMORY.md`, which indexes the notes, and the individual topic files change or disappear only when you or Claude edits or deletes them. Session transcripts follow a different rule: Claude Code removes old ones once a retention period passes, and that sweep leaves the memory files in the memory directory alone. The setting that defines the period is `cleanupPeriodDays`.